Moving a refused, cached conversation down a list of backup Claude models involves both routing and billing. The routing stops at the first model that gives an answer, or at the end of the list, and each attempt carries the request originally sent. On the billing side, fallback credit gets redeemed with no action from the developer, which prevents a second cache-write charge. Both are handled by client-side fallback, the beta middleware in the Claude SDKs.